With a holiday coming, Devin, the front-office manager at a dental clinic, has a list: change the opening hours shown on Google, answer four new patient reviews, and put up a photo of the renovated waiting room. He would like help, but he does not want anything to go public before he has seen it.

Google Business Profile by Markifact, a plugin in the Claude marketplace, covers each item. According to its listing, Markifact's Google Business Profile MCP replies to reviews, publishes posts and photos, and updates hours and business details. The listing also answers Devin's worry: "Every change waits for your approval." By that description, the new hours, each of the four review replies and the waiting-room photo would all be held until Devin approves them.